**A three-step move for a procurement team**

An IT administrator at a logistics company is writing a short handout. Buyers who are switching from another AI service keep asking how to carry over what that service learned about them. The company's Claude Enterprise organization is one of the small number of Team and Enterprise organizations still on the legacy memory experience.

Claude's memory import, available on the web and in Claude Desktop, covers this in three steps:

1. Export your memory from the current AI service by giving it a prompt that lists everything it has stored about you.
2. Open the import flow in Claude.
3. Paste the exported text into the text box and click "Add to memory."

The handout should also say that imports are experimental, so Claude may not always incorporate imported memories successfully.